# The Environment and Directory of a Claude Agent SDK Session

A Claude Agent SDK session runs inside a Claude Code subprocess. Two groups of options describe that subprocess's surroundings: one for environment variables and one for the filesystem.

**Environment variables.** The `env` option sets variables for the Claude Code process. Left unset, it lets the subprocess inherit your environment in both TypeScript and Python. Once it is set, the languages diverge. Python merges your values over the inherited environment, and your values win where names collide. TypeScript replaces the subprocess environment with what you pass.

One use is sending API traffic through a gateway by setting `ANTHROPIC_BASE_URL`. Because Python merges, a single entry is enough:

```python
options = ClaudeAgentOptions(
    env={"ANTHROPIC_BASE_URL": "https://gateway.example.com"},
    cwd="/path/to/repo",
)
```

Variables passed this way can also configure Claude Code itself, for example to tune API timeouts and stall detection.

**Working directory.** The `cwd` option chooses where the session runs, and its default is your own process's working directory. Running somewhere else means starting another session with that `cwd`. Claude Code reads the directory to decide three things:

1. which project's settings and hooks load,
2. where session skills are discovered,
3. which project a stored session belongs to.

**Additional directories.** When tools need files outside the working directory, add those paths with `additionalDirectories` in TypeScript or `add_dirs` in Python. An additional directory grants file access, not configuration, so it is no substitute for pointing `cwd` at the project whose configuration you want.